When a dashboard filter changes, the charts already on the page need new labels and values, and a chart may carry one dataset or several. Anthropic's build-dashboard skill (data plugin, anthropics/knowledge-work-plugins) covers both cases with a single test:

```javascript
if (Array.isArray(newData[0])) {
```

A true result means multiple datasets, so each inner array is assigned to `chart.data.datasets[i].data`. A false result sends the whole of `newData` to `chart.data.datasets[0].data`. Before that test, `chart.data.labels` is set to the new labels. The Chart.js helper that does this is `updateChart(chart, newLabels, newData)`.